`"max_workflow_runs_error"` signals that a Claude Managed Agents (beta) session was already at its maximum of open dynamic workflow runs, 10 by default, when the agent tried to start another. Idle runs count as open. The value appears as `error.type` on a `workflow_run.error` event whose `workflow_run_id` is null, since no run was created. The agent's tool call also receives an error. Only runs open at the same moment are capped; the total over a session's life has no limit.